**Go or no-go: four requests to start a Keycloak setup**

An administrator receives four requests to configure Keycloak as the authorization server for workload authorization grants, which a self-hosted Claude Managed Agents deployment signs so that its agents can get tokens for an MCP server. Each is judged before any work begins.

**Request A.** Keycloak's address redirects visitors to another host. *No-go.* Keycloak has to sit at an `https` URL that doesn't redirect.

**Request B.** The deployment's servers run 45 seconds ahead of Keycloak. *No-go.* The difference between the clocks must be below 30 seconds.

**Request C.** The team has the issuer URL and the key set file, but describes the MCP server's scopes as "something like read and write." *No-go.* Every Keycloak client scope takes the name of the MCP scope it represents and has **Include in token scope** turned on under **Settings**. The exact scope names are required inputs, and so is the server's exact URL.

**Request D.** All inputs are present and the clocks differ by 4 seconds. The team wants to reuse the realm of its calendar MCP server for a new wiki MCP server. *Go, but in a new realm.* Keycloak leaves `resource` unchecked, and the substitute is a realm confined to one deployment's agents and one MCP server with one tenant. Sharing would let one MCP server get a token that the other accepts. An additional deployment would need its own realm as well.

Request D carries one more condition for the operator briefing. For the new realm, the deployment's operator lists only the wiki server's full URL, and no other server may live under that URL's path.